**Q: I'm new to MCP servers. What are my options for auth, and what's the simplest one?**

Anthropic's `build-mcp-server` skill describes three tiers in its auth reference. Tier 1 is no auth or a static API key. Tier 2, the preferred OAuth route, is OAuth 2.0 via CIMD (Client ID Metadata Document). Tier 3 is OAuth 2.0 via Dynamic Client Registration (DCR).

Tier 1 is the simplest. The user provides a key once at setup, and the server reads it from an environment variable, throwing an error if it is unset:

```typescript
const apiKey = process.env.UPSTREAM_API_KEY;
if (!apiKey) throw new Error("UPSTREAM_API_KEY not set");
```

This works for local stdio servers, MCPB bundles (a local server packaged with its runtime) and remote servers alike. The reference says to stop there if that is all you need.